**Subtotal: For Brands: purchase data in conversation**

Subtotal is a company that connects brands to verified purchase history. The history comes from consumers, who choose to share it from their accounts at retailers such as Amazon, Walmart and Target. A brand working with Subtotal therefore sees retail purchases that its customers have decided to pass along.

Subtotal: For Brands is the plugin, listed in the Claude marketplace, that brings this data into Claude. It has two purposes. One is answering questions about the verified retail purchases that customers share with the brand. The other is managing which retailers appear in Subtotal Link, where each enabled retailer has its own URL.

The intended users are marketing, insights and operations teams. Rather than writing SQL or exporting reports, they put their questions to Claude in plain English. The questions can concern five subjects: purchases, items, brands, retailers and connections. Typical examples are top products, spend by retailer, monthly trends, average order value and repeat buyers.

The plugin's listing sets boundaries on these answers. It states that each answer is scoped to the data and access settings of the user's own team. It also says that queries are read-only and that they run under three limits: the number of rows, the size of the response and the run time.